**I'm new to Zoom integrations and just want "hello" to show up in a Team Chat channel. As long as I have the channel's ID, I can post into any channel, can't I? And what's the smallest body I can send?**

Having the ID isn't enough: the channel has to be one that the authenticated user can access. The team-chat skill in the Zoom plugin, a partner-built Claude plugin in the GitHub repository anthropics/knowledge-work-plugins, lists this as a common pitfall with the Zoom Team Chat API, which sends messages as that user.

The skill's minimal JSON payload has just two fields. `message` holds the text, and `to_channel` holds the channel ID:

```json
{
  "message": "Hello from my integration",
  "to_channel": "CHANNEL_ID"
}
```

Replace `CHANNEL_ID` with the ID of an accessible channel and send the body to `POST https://api.zoom.us/v2/chat/users/me/messages`.